A seed company's script loops over four regional Slack channels and writes different planting-season guidance for each into the shared catalog toolset. Afterward, new conversations with Claude in all four channels get the wording meant for the last region.

The toolset is a Claude Tag Bundle, a named set of access with optional instructions, and a Bundle holds a single instruction text. Every channel and workspace where it is attached shares that text, so each pass of the loop replaced the one before. A channel's or workspace's own instructions are separate from the Bundle's. Guidance that holds wherever the catalog tools are used belongs on the Bundle, and regional guidance goes to each channel by changing its Claude Tag settings. Only sessions that start after a Bundle update get the new text. The Claude Tag API is in beta and limited to Claude Enterprise organizations.